**Scoping brief: one tool loop for several models and clouds**

A team maintains a library that answers questions with Claude and a tool, and wants to know how widely the pattern is supported before promising it to other teams.

**The pattern.** The Messages API takes a conversation and returns Claude's next message. A question that needs one tool call therefore spans two requests, and the library has to construct the second from the first response. That response can include a `thinking` block next to the `tool_use` block that holds the call.

**Status.** Anthropic lists this tool loop with thinking as stable. It is ZDR eligible, with restrictions that apply to Covered Models.

**Platforms, each stable:**
- Claude API
- Amazon Bedrock, and Amazon Bedrock (bedrock-runtime)
- Claude Platform on AWS
- Claude Models on Google Cloud, both Anthropic managed and Google managed
- Microsoft Foundry

**Supported models:**

| Family | Model IDs |
|---|---|
| Fable | `claude-fable-5-2`, `claude-fable-5-1`, `claude-fable-5` |
| Mythos | `claude-mythos-5-2`, `claude-mythos-5-1`, `claude-mythos-5`, `claude-mythos-preview` |
| Opus | `claude-opus-5-6`, `claude-opus-5-5`, `claude-opus-5`, `claude-opus-4-8`, `claude-opus-4-7`, `claude-opus-4-6`, `claude-opus-4-5-20251101` |
| Sonnet | `claude-sonnet-5-6`, `claude-sonnet-5-5`, `claude-sonnet-5`, `claude-sonnet-4-6` |
| Haiku | `claude-haiku-5-5`, `claude-haiku-4-5-20251001` |

**A rule the library must enforce.** The `thinking` block goes back to the API in the `assistant` message of the follow-up request, together with the `tool_use` block. In Anthropic's example, `claude-opus-5-6` returns `{ "type": "thinking", "thinking": "", "signature": "EosnCkYICxIMMb3L" }`. The empty string makes the block look disposable, yet it carries a `signature` and is still required during tool use. The library should not offer a setting that strips such blocks from a tool loop.